**Worked example: matching Ideals plugin tools to the life of a project**

The Ideals plugin for Claude lets a user work on an Ideals project from within Claude. Its marketplace listing gives tool names, and this example pairs each stage of a project with the tools whose names fit that stage.

*Starting out.* A project lead wants a new project. The listed project and account tools include `create_project`, along with three retrieval tools: `get_current_user`, `get_corporate_accounts` and `get_attributes`.

*Laying out folders.* For structure, the plugin lists both a singular `create_folder` and a plural `create_folders`.

*Bringing in people.* The lead then turns to the team. The names that fit are `add_users_to_project` and `create_group`, with `get_group_details` for looking at a group.

*Working with documents.* During the project, the relevant names are `get_folder_documents`, `get_document_summary`, `copy_documents`, `download_file` and `export_document_index`.

*Cleaning up.* Removal tools exist for several kinds of object. People and groups have `delete_users` and `delete_groups`. Documents have two separate entries, `delete_documents` and `delete_documents_from_recycle_bin`.

*Ending the project.* Two listed tools refer to closure: `close_project` and `cancel_closure_schedule`.

The order of stages here is an illustration. The Ideals listing itself presents the tool names alphabetically, beginning with `add_users_to_project`.